**In my Python script, `client.beta.dreams.create(...)` returns instantly with nothing in `outputs`. I expected it to block. What's the right way to wait?**

Poll the dream by its ID. In Claude Managed Agents, a dream (research preview) is an asynchronous job that reorganizes a memory store using past sessions, so the create call hands back a `pending` resource while the work happens later. Keep refreshing it while the status is still active:

```python
import time

while dream.status in ("pending", "running"):
    time.sleep(10)
    dream = client.beta.dreams.retrieve(dream.id)
```

The loop exits once the dream is `completed`, `failed` or `canceled`, so check which of those you got. Plan for a real wait: dreams typically take minutes to a few hours, and the number of input transcripts drives that duration.